**Checking my understanding before rollout: once I add a single `allow` for `addin.access` on open files in Claude for Office, everything not on that list gets blocked, unlabeled documents included?**

Correct. In `access_policies`, the first `allow` written for an (action, resource type) pair flips that scope to default-deny. Only files matching an `allow` statement's identifiers pass, and unlabeled files no longer pass either. A matching `deny` still wins over a matching `allow`. This statement limits the add-in to two approved Microsoft Purview sensitivity labels:

```json
{
  "effect": "allow",
  "action": "addin.access",
  "resource": {
    "type": "open_file",
    "identifiers": [
      { "type": "mip_label_guid", "equals": "<general-guid>" },
      { "type": "mip_label_guid", "equals": "<public-guid>" }
    ]
  }
}
```